For its first release, a birdwatching app let Claude call a lookup function to fetch species notes, and every answer came with footnotes. The next release fetches the notes itself as soon as the user picks a bird. Will the footnotes survive the change, or does the prompt need a new instruction?

They survive without one. The Messages API takes `search_result` blocks either inside a tool result or directly in a user message. On supported models such as `claude-sonnet-5-6`, Claude attaches `search_result_location` citations automatically when it uses information from either kind, so the footnote renderer stays as it is.

The condition is that each block still carries `"citations": {"enabled": true}`. Citations default to off, and every search result in a request must use the same setting. One exception applies to both routes: a prompt asking for only JSON may produce few or no citations.